Field technicians at a repair company tap a customer's number in the dispatch app to start a call. Those carrying Android devices report that the tap does not launch the call, and Mei, the mobile tester, suspects a bug in her team's code.

A platform limit may explain it. The Zoom Phone troubleshooting guide in the Zoom Plugin, a partner-built Claude plugin in the anthropics/knowledge-work-plugins repository, includes an Android caveat among its checks for URI launch inconsistencies. According to the guide, the docs explicitly note no `zoomphonecall`/`tel` support on Android, and the reason given is system limitations.

A URI scheme is the prefix at the start of a link. The guide lists `callto:`, `tel:`, `zoomphonecall://` and `zoomphonesms://` as valid schemes, but the Android caveat applies to `zoomphonecall` and `tel`. Mei should check whether the dispatch app's links use either one, and whether the app handles this platform caveat.